The algorithmic-art skill belongs to the Document Skills plugin in the Claude marketplace on claude.com. Its listing describes it as "Creating algorithmic art using p5.js with seeded randomness and interactive parameter exploration." The description says to use the skill when users request things such as creating art using code, generative art, algorithmic art or flow fields.